Each developer at Noor's company has an SSH client installed in their own Windows profile, so no single fixed path suits everyone.

Claude Desktop v4.4212.0 (2026-10-29) let `sshClientPath` on Windows begin with `%LOCALAPPDATA%\`, read as the signed-in user's own local app data folder. It counts only when machine-wide policy (HKLM) itself sets it as a plain string (REG_SZ), an administrator sets `sshTransport: system-openssh`, and Claude does not run with administrator rights. Otherwise SSH sessions do not connect. A configuration server, where one is in use, must repeat this value and `sshTransport`, or the device's values are not used.

Noor has a risk to weigh. The user can replace a program in that folder, so with such a value that user can get around `sshClientPath` and `sshHostAllowlist`, and the program can see SSH passwords.